An agent toolset declared with nothing but its type still works in the Claude Managed Agents beta, as this Python SDK call shows:

```python
agent = client.beta.agents.create(
    name="Coding Assistant",
    model="claude-opus-5-6",
    tools=[{"type": "agent_toolset_20260401"}],
)
```

The toolset comes up enabled under `always_allow`, meaning its calls aren't checked, although Amazon Bedrock uses other defaults. The field left out is the optional `default_config` (`defaultConfig` in Java and PHP, `DefaultConfig` in C# and Go).